**How to feed device IDs into Zoom Probe SDK audio and video tests**

These steps follow the Diagnostic Page Pattern example in the probe-sdk skill of the Zoom plugin, found in Anthropic's knowledge-work-plugins repository. They assume that `prober` is a `Prober` instance from `@zoom/probesdk`, that `devices` is the error-free result of `prober.requestMediaDevices()`, and that `videoCanvas` is the argument passed to `runDeviceChecks`.

**Step 1: pick one device of each kind.** Every entry in `devices.devices` has a `kind`. Take the first `"videoinput"` entry as the camera, the first `"audioinput"` entry as the microphone and the first `"audiooutput"` entry as the speaker.

```javascript
const cameraId = devices.devices?.find((d) => d.kind === "videoinput")?.deviceId || "default";
const micId = devices.devices?.find((d) => d.kind === "audioinput")?.deviceId || "default";
const speakerId = devices.devices?.find((d) => d.kind === "audiooutput")?.deviceId;
```

The camera and microphone lines substitute `"default"` when the search finds nothing. The speaker line has no such substitute.

**Step 2: test audio.** Call `diagnoseAudio` with three arguments: the microphone settings, then the speaker settings, then the number 5000. Both settings objects set `video: false`.

```javascript
const audioResult = await prober.diagnoseAudio(
  { audio: { deviceId: micId }, video: false },
  { audio: { deviceId: speakerId }, video: false },
  5000
);
```

**Step 3: test video.** Give `diagnoseVideo` the camera ID in its first argument and the rendering options in its second.

```javascript
const videoResult = await prober.diagnoseVideo(
  { video: { deviceId: cameraId } },
  { rendererType: 2, target: videoCanvas }
);
```

Before changing either rendering option, keep the example's warning in mind: "`rendererType` target requirements must match chosen renderer."